**Does listing a tool make Claude call it?**

Listing a tool makes it available but does not require a call. A Messages API request that carries a `tools` array and nothing about tool selection leaves the decision to Claude, which may call one of the tools or answer in plain text. That behavior is the `auto` option of the `tool_choice` parameter, applied by default whenever tools are present. Remove the tools from the request and the default becomes a different option, `none`, under which Claude can't call tools.